**Merging forty result formats into one**

A sports statistics site has Claude Opus 5.6 turn match reports into JSON, with a separate output schema for each of forty leagues. On match days the Claude API returns 429s with error code `schema_compilation_rate_limit_exceeded`, meaning the organization has used up its share of time to compile JSON output schemas.

On Claude Opus 5.6 and Claude Sonnet 5.6 there are two fixes: retry later, or send fewer different schemas. Since the leagues report nearly identical fields, one shared schema can replace the forty.

The team also plans a Vertex AI deployment, where consolidation may not be enough. On Amazon Bedrock and Vertex AI, where the condition appears as a 529, the error is more likely even with one schema. The same holds with HIPAA readiness or a customer-managed encryption key. In those setups, requests should be sent more slowly.